**Turning on Claude Sonnet 5.5 progress summaries from Ruby, C# or Go**

Developers porting a request that shows Claude Sonnet 5.5's progress-note summaries need the right field spelling for their language. The value is `"updates"`, used with adaptive thinking and the `thinking-display-updates-2026-08-18` beta in the `anthropic-beta` header. In the Ruby SDK the field takes a trailing underscore, `display_`. In the C# and Go SDKs it is `Display`, found on `Thinking`, and the tool list there is `Tools`. All of these correspond to the Claude API names `display`, `thinking` and `tools`.